**Q: To drop only cells with high mitochondrial content using single-cell-rna-qc, I need to flip the threshold mask before filtering, don't I?**

Yes. An example in the single-cell-rna-qc skill of Anthropic's Bio-Research plugin filters only on mitochondrial percentage (MT%) using functions from `qc_core.py`:

```python
adata = ad.read_h5ad('input.h5ad')
calculate_qc_metrics(adata, inplace=True)

# Only filter high MT% cells
high_mt = apply_hard_threshold(adata, 'pct_counts_mt', 10, operator='>')
adata_filtered = filter_cells(adata, ~high_mt)
adata_filtered.write('filtered.h5ad')
```

Here `ad` is the anndata package. `apply_hard_threshold` marks cells whose `pct_counts_mt` exceeds 10, and `~high_mt` inverts that boolean mask so the high-MT% cells are removed. The result is then written to `filtered.h5ad`.